While planning a storage cleanup, a cloud administrator at a furniture retailer wants to avoid removing a bucket that an agent depends on. She needs the folder's address, the bucket's location and the place where the agent sees the files.

The `anthropic_beta_bedrock_agent` data source in the public-beta Anthropic Terraform provider reports all three for a Managed Agents agent on Amazon Bedrock. Within the `skills` list, which describes folders of skills available to the agent, `skills.s3_mount` has three read-only string fields. `mount_path` says where the folder is mounted in the sandbox, `region` is the AWS Region of the bucket, and `s3_uri` is the S3 folder itself. She can list the mounts and compare them with her cleanup candidates.

```hcl
data "anthropic_beta_bedrock_agent" "catalog" {
  agent_id = var.agent_id
}

output "s3_mounts" {
  value = [for s in data.anthropic_beta_bedrock_agent.catalog.skills : s.s3_mount]
}
```